A systems owner at a software company wants integrations ranked by their number of write calls. Her request for June works, but the same request covering May and June comes back with a 400 error.

She is using `order_by` on the Claude API's Get Connector Usage endpoint. It accepts `connector_name` (the default), `distinct_user_count`, `read_call_count`, `unclassified_call_count` or `write_call_count`, and an unsupported value returns 400. The three call-count fields have a date limit: sorting by `read_call_count`, `write_call_count` or `unclassified_call_count` returns 400 when the requested dates include a day before 2026-05-29. Starting the range on that day avoids the error:

```
GET /v1/organizations/analytics/connectors?starting_date=2026-05-29&ending_date=2026-07-01&order_by=write_call_count
```

For earlier dates, that limit does not apply to `distinct_user_count`. The endpoint requires a Claude Enterprise plan and an API key with the `read:analytics` scope.